**A colleague told me the 4D Framework is taught in the Creative Lenses part of Claude Academy's "AI Fluency for creative work". I looked there and can't find it. Where is it?**

Your colleague has the section wrong. In "AI Fluency for creative work", the lesson "The 4D Framework" belongs to the section named "The AI Fluency Framework", which is the third section of the course. "The Creative Lenses" is the section just before it, and it holds only "The creative value lens" and "The production lens". Go one section further down the Claude Academy outline and you will see "The 4D Framework" listed under "The AI Fluency Framework", ahead of The Inner Loop and The Outer Loop.